**Q: I've managed accounts for years and usually dig through search terms by hand to find money going nowhere. Is there a shortcut in Adspirer Marketing Analytics?**

The `/wasted-spend` command does that review. Part of the Adspirer Marketing Analytics plugin for Claude, it examines ad spend that is not converting across your connected ad platforms. Search terms are one of the things it looks at, along with items such as keywords, placements and audiences. For each case it finds, it proposes a fix. The review is read-only, so the fixes arrive as proposals and the command does not apply them to your accounts.